**Q: `GET /v1/files` works for my service, yet `POST /v1/files` returns HTTP 403 with the same identity. Is the upload endpoint broken?**

A missing permission produces exactly this result. Claude Models on Google Cloud (Anthropic managed) controls access through Google Cloud IAM (Identity and Access Management), and every API route needs one permission from the `claude.googleapis.com` service. When the caller doesn't hold the permission for the route it hits, Google Cloud answers with HTTP 403. The two routes in your case need different permissions: listing files needs `files.list`, while uploading needs `files.create`. An identity with only `roles/claude.viewer` holds the first and lacks the second. Granting `roles/claude.user` on the Google Cloud project supplies `files.create`.